**Q: A friend mentioned Base44 to me. I think it's the Wix-owned tool where you describe an app and it gets built, with no coding needed. Have I got that right?**

Yes. Base44 is a platform meant to make app creation accessible to people who don't write code, and it is now part of Wix. You describe what you want in natural language, and Base44 turns that description into a fully functional application, including a backend, a database, user logins and analytics. Anthropic profiles the company in a Claude Platform customer case study, which explains how Base44 uses Claude for planning, interface design and code generation, with Claude Sonnet as its default model.